A developer on a language-tutoring app upgraded the Anthropic Python SDK and left the monitoring setup code alone, since its calls under `beta` still ran. The code then stopped finding `delivery_health.last_error` in the responses.

In upgraded SDK and CLI versions, the telemetry destination methods under `beta` still exist, but they no longer send the `telemetry-destinations-2026-08-11` beta header. They therefore return only the new names, here `delivery_health.traces.last_error`. A destination is the OTLP endpoint, with its credentials, that receives OpenTelemetry spans from the Claude API.

The migration consists of upgrading, moving the calls out of `beta`, and reading the new names. Creating a destination in Python with admin credentials looks like this:

```python
client = anthropic.Anthropic()

destination = client.organization.telemetry_destinations.create(
    endpoint_url="https://gateway.example.com/otlp",
    headers={"authorization": "Bearer YOUR_OBSERVABILITY_API_KEY"},
    traces={"content_mode": "metadata_only"},
    workspaces={"type": "all"},
)
```